**True or false: identities and permissions for the secret store**

These statements concern a self-hosted Claude Managed Agents server that keeps vault credential secrets in an external secret manager, configured in the `secret_store` section of its settings file.

**1. An AWS block names a region.** True. It has `type: aws_secrets_manager`, a `region` such as `us-east-1`, and a `prefix` such as `cma-server/prod/`, the name prefix reserved for the server's secrets.

**2. You write the access policy from scratch.** False. The release archive's `iam/` directory supplies a file for each manager. For AWS, fill in the placeholders in `aws-secrets-manager-policy.json` and attach the policy to the identity that the server runs as. HashiCorp Vault follows the same steps with `hashicorp-vault-policy.hcl`. For Google Cloud, `gcp-secret-manager-role.yaml` carries commands in its comments, and you run them. The goal is one identity, confined to the prefix.

**3. The AWS secret store uses a login method of its own.** False. The server authenticates to AWS, and to Google Cloud, as it does for inference. For Azure Key Vault it uses Microsoft Entra ID, as with Microsoft Foundry.

**4. An Azure role can be limited to the prefix.** False. The role spans the whole key vault, so the deployment gets a dedicated key vault that uses Azure role-based access control. Replace `SUBSCRIPTION_ID` in `azure-key-vault-role.json`, create a custom role from the file, and assign it on that key vault to the server's identity.

**5. With HashiCorp Vault's `kubernetes` login, the Vault role binds to the `cma` namespace.** False. That namespace belongs to the sandboxes. The role binds to the server's namespace and service account. The method, written as `kubernetes: { role: cma-server }`, works only on your own Kubernetes install whose server pod has a service account token. Pods from the server Helm chart have no such token.